**Embeddings are generating fine for all my chunks. Isn't that semantic search finished?**

Generating them is the quick, straightforward part. The core of semantic search in a RAG (retrieval-augmented generation) pipeline is comparing embeddings to determine which text chunks are most similar to the user's question.

An embedding is a list of numbers representing the meaning of some text, and semantic search uses one for the question as well as one for each chunk. So for a question like "How many bugs did engineers fix this year?", you still need to compare its embedding against those of your chunks. When building RAG with the Claude API and an embedding provider such as VoyageAI, the real challenge is using the embeddings effectively to find the most relevant content.